**Future cancellation on Java 9 and later**

Future cancellation in the Anthropic Java SDK reaches beyond the `CompletableFuture` itself when the application runs on Java 9 or later. Canceling the future of an async Claude API call aborts the underlying HTTP request, and it also ends any retries for that call.

```java
CompletableFuture<Message> message = client.async().messages().create(params);
message.cancel(true);
```

The SDK itself supports Java 8, but this abort-and-stop-retrying behavior is specified for Java 9 or later.